Losing access to the standalone Claude Science app doesn't end the chance to move your work into Claude. An organization that blocks adding app work now may permit it later, and you can add the work at that point, unless the organization has HIPAA compliance enabled and March 31, 2027 has passed. To preserve that chance, hold on to your Claude Science folder, meaning the `.claude-science` folder or whichever other data location you picked. It may contain the only copy of your app work.